**Model deprecations: status and retirement for all Claude models**

Found at https://platform.claude.com/docs/en/about-claude/model-deprecations, the Model deprecations page of Claude Platform gives the lifecycle status and the retirement commitment of every Claude model. That coverage makes it the place to check both facts for any model an application depends on. Claude Opus 5.5 shows what these values look like: its status is Active (legacy), and its retirement is set for not sooner than September 22, 2027.